**A note in the README of a novel-editing tool**

"Claude keeps its old reasoning in the conversation," says a line in the README of a manuscript-editing tool built on the Claude API. A teammate wrote it after testing one model. The tool now lets authors pick among several Claude models for long editing conversations, and a new hire asks whether the line is safe to build on.

It is safe only for the model it was checked against. With the thinking feature, responses contain thinking blocks, and which earlier thinking blocks are kept varies by Claude model. One sentence cannot describe every model in the picker. The team should rewrite the note as a per-model entry and confirm it again whenever a model is added or swapped. Anthropic lists which earlier thinking blocks each model keeps in the Thinking context and caching reference.